The file `reference/oee.md` belongs to the daily-production-report skill in Claude for Manufacturing, a plugin in the `anthropics/claude-plugins-official` repository. It sets out five sanity checks to run before reporting OEE, the plant metric computed as Availability × Performance × Quality. Each component must lie within 0–100%, and so must the composite. Total count must equal good plus scrap plus rework. Run time must not be greater than planned production time. Finally, every asset in the plan must appear in the output. Each check is paired with a note on what a failure means or what to do about it.